A denial is never the AI's recommendation on a prior authorization request when the default mode is in use; the only two outputs are APPROVE and PEND. A payer that wants different decision logic configures it in a file named `rubric.md`. This behavior belongs to the Prior Authorization Review Skill, a Claude Code skill in Anthropic's experimental Claude for Healthcare plugin, whose README states it under the disclaimer "AI DECISION BEHAVIOR."